**`legal_attestation_required` error**

`legal_attestation_required` is an HTTP 400 error in the Claude API's beta Organization API, meaning that a connector cannot be enabled through this API. The organization must accept legal terms each time it enables a connector, and only a signed-in owner can do that. An owner who enables the connector in claude.ai approves the Connector Request.

```
details: BetaLegalAttestationRequiredErrorDetails
  error_code: "legal_attestation_required"
```